**Which statuses can a self-hosted work item have? I planned to handle `completed` and `failed`.**

Neither of those is a valid value. In the Claude API (beta), a work item is a unit of work in a self-hosted environment, returned as a `BetaSelfHostedWork` object. Its `state` field reports the current state and has exactly five possible values:

- `"queued"`
- `"starting"`
- `"active"`
- `"stopping"`
- `"stopped"`

Write your handling against those five strings. One transition between them comes from the Acknowledge Work endpoint, which moves an item from `"queued"` to `"starting"` and removes it from the queue.